For months, a nightly script at a wedding-planning marketplace has listed the places where Claude API traces are sent. It was written during a preview period, nobody has touched it since, and the new on-call developer wonders whether it is about to break.

The script calls the telemetry destinations API. A destination tells the Claude API which OTLP endpoint receives its OpenTelemetry spans and how to authenticate there. Requests that still send this header keep working:

```
anthropic-beta: telemetry-destinations-2026-08-11
```

That includes requests from the SDK and CLI versions released during the beta. Their responses keep the beta's field names, so the script's parsing still matches what comes back.

Migrating takes two changes made together: remove the header, and read the new names. For example, `delivery_health.last_error` becomes `delivery_health.traces.last_error`.